A bond trader in London starts the day with one question: how much more do long UK government bonds yield than short ones, and what shape does that give the curve?

Step three of the `/macro-rates` command in the LSEG Financial Analytics Plugin, from Anthropic's anthropics/financial-services repository, addresses it. The command tells Claude to call `interest_rate_curve` for the country's government curve in two stages, list and then calculate. From the result, Claude is to extract yields at standard tenors, a tenor being a time to maturity.

Three slopes, each the yield gap between two tenors, are then computed: 2s10s (2-year against 10-year), 3M-10Y (3-month against 10-year) and 5s30s (5-year against 30-year). The step ends with a classification of the curve shape.

For the UK curve the trader runs:

```
/macro-rates GB
```